**How to pick the text editor tool's schema stub in Python**

Claude's text editor tool lets Claude request file operations through the Claude API. Although the full schema is built into Claude, requests that use the tool must still include a schema stub, which is a small object with two fields: `type` and `name`. Claude sees the stub and automatically expands it into the full text editor tool specification behind the scenes.

**Step 1: Identify the model.** The correct stub depends on which Claude model receives the request, so the model name is the input to the choice.

**Step 2: Write a selector function.** The Claude Academy course "Building with the Claude API" uses this Python pattern:

```python
def get_text_edit_schema(model):
    if model.startswith("claude-3"):
        return {
            "type": "text_editor_20250124",
            "name": "str_replace_editor",
        }
    else:
        return {
            "type": "text_editor_20250728",
            "name": "str_replace_based_edit_tool",
        }
```

**Step 3: Read the two branches.** A model whose name starts with "claude-3" gets the type `text_editor_20250124` with the name `str_replace_editor`. Any other model name gets the type `text_editor_20250728` with the name `str_replace_based_edit_tool`. Both fields change between the branches, so the type and the name are chosen together as a pair.

**Step 4: Check the version string for your model.** The tool version strings for all model versions are listed at https://platform.claude.com/docs/en/agents-and-tools/tool-use/text-editor-tool. Compare the value that the function returns against that list.

**Step 5: Include the stub when making requests.** Send the returned object with the requests in which Claude should have the text editor tool available.